**One secret, from first day to last, in Claude Managed Agents**

This timeline follows a single token through the beta vault API of Claude Managed Agents. Every request carries `anthropic-beta: managed-agents-2026-04-01`.

**Day 1: a container.** Secrets are kept in vaults, where Anthropic manages them for the developer. The engineer first sends `GET /v1/vaults` (ListVaults) to see what exists, finds nothing suitable, and sends `POST /v1/vaults` (CreateVault).

**Day 1, later: the secret.** Inside a vault each secret is a credential. `POST /v1/vaults/{vault_id}/credentials` (CreateCredential) adds the token, and a `GET` to the identical path (ListCredentials) confirms that the vault now holds it.

**Day 2: first use.** The engineer lists the vault's ID in a session's `vault_ids`. That listing is what attaches the vault to the session.

**Month 3: a change.** The credential needs editing. Its own path handles both the look and the edit:

```
GET  /v1/vaults/{vault_id}/credentials/{credential_id}
POST /v1/vaults/{vault_id}/credentials/{credential_id}
```

The `GET` is GetCredential and returns metadata about the credential. The `POST` is UpdateCredential.

**Month 9: the end.** The integration is shut down, and the API offers two separate operations for the leftover credential. `DELETE` on the credential's path runs DeleteCredential. Archiving has its own endpoint, ArchiveCredential, at `POST /v1/vaults/{vault_id}/credentials/{credential_id}/archive`, and it acts on that one credential. The engineer archives the token.

**Month 12: the container follows.** With the project closed, the whole vault is archived through ArchiveVault, `POST /v1/vaults/{vault_id}/archive`, which is likewise distinct from deleting the vault.